**I want a little emoji that jitters like it's shivering. How does the slack-gif-creator skill suggest doing that?**

Anthropic's slack-gif-creator skill treats this as a shake or vibrate effect, and it builds it by offsetting the object's position with an oscillation. You feed the frame index into `math.sin()` or `math.cos()` and use the result to shift the object from frame to frame. The offset can go on the x position, the y position, or both. For a natural feel, the skill also says to add small random variations on top of the oscillation.